To judge an incoming subpoena, Claude needs to know whether a related matter exists, whether a legal hold is in place, which regulators the company deals with, how the house handles privilege and when to escalate. In claude-for-legal's litigation-legal plugin, related matters and hold status come from `~/.claude/plugins/config/claude-for-legal/litigation-legal/matters/_log.yaml`, while regulators, privilege conventions and escalation norms come from `~/.claude/plugins/config/claude-for-legal/litigation-legal/CLAUDE.md`. Both files, plus the subpoena document, are what Anthropic's subpoena-triage skill loads as context.